**Errors that report a failure without a way forward**

Telling an agent that a function is undefined identifies the problem but leaves it without a next step. After trying several logarithm names during a pH calculation, an agent observed that it had been offered neither a substitute nor any hint about accepted syntax, and it asked for messages that point to the right form. It was describing the error messages of the `calculator` tool under test in the Claude Cookbook's "Tool evaluation" notebook, a Python example dated September 10, 2025, that runs on `claude-sonnet-4-6` in its code.